**Q: Some `user` messages in our Claude Tag transcripts have a `delivery` object. What is it?**

I pull Claude Tag sessions from the Compliance API's remote session endpoints and can't tell why only some messages carry this.

**A:** A Claude Tag session can receive messages outside a person's turn. These include messages from other Claude sessions and Slack posts from other bots. Most of them come back in the transcript with the `user` role and a `delivery` object, which says how the message arrived and, where that was recorded, who sent it.

Note the word "most": the object isn't guaranteed on every such message, and a `user` message without `delivery` isn't necessarily from a person. The session endpoints are available only to Claude Enterprise organizations and need a Compliance Access Key with the `read:compliance_user_data` scope.